Reviewing a teammate's Python file, Hiro sees two things that both seem to talk to the tool server. He can't tell which one the team wrote and which one comes from a library, so he doesn't know what is safe to change.

The file follows the example Model Context Protocol (MCP) project in the Claude Academy course on Claude with Google Cloud's Vertex AI. There, the client side in `mcp_client.py` has two components. The MCP Client is a custom class that the developer writes to make using the session easier. The Client Session is the actual connection to the MCP server, and it is part of the MCP Python SDK. So the class is the team's own code, while the session comes from the SDK. The class's methods reach the connection through `self.session()`, as in `await self.session().list_tools()`.